# Design note: tagging work outside projects in Claude Desktop on 3P

**Context.** We use usage tags (beta) in Claude Desktop on 3P, the administrator-defined labels that users fill in for cost tracking. The open question is how to treat chats, sessions, and scheduled tasks that aren't in a project. The optional `chatsAndSessions` field of each tag decides this, on Claude Desktop 19.28495.1 or later.

**Options.** The default, `off`, doesn't let users add the tag to such work. With `optional`, they can add it. With `required`, a first message waits until the tag has a value, and the creation of a scheduled task waits in the same way.

**Decision.**

```json
{
  "usageTags": [
    { "name": "client", "chatsAndSessions": "required" }
  ]
}
```

**Consequences for reporting.**

- *Untagged usage remains possible.* The `required` value isn't a guarantee. A scheduled task that already exists doesn't ask for the tag, for example, so reports built on collector data need to allow for usage with no value.
- *Scheduled tasks repeat their tags.* Users set the values in the task's form, and each run is labeled with them. A task scheduled by Claude takes its tags from the chat or session that created it, so a wrong value in that chat carries into the task's runs.
- *Values carry over.* New chats, sessions, and scheduled tasks start with whatever the user last chose on that computer. A filled-in tag may therefore reflect earlier work. Quick Entry uses those remembered values without showing them, which we should mention when we announce the tag to users.